Hidden dependencies and business logic in a claims processing system written in C came to light through detailed diagrams, which Claude produced after an insurer's team asked it to analyze the architecture they already had. That analysis was the starting point of a move to Java carried out with Claude Code. The account is a sample scenario about an unnamed insurance company, used to illustrate language migration in Anthropic's Code Modernization Playbook.